**I assumed that every tunneled MCP server in Claude Enterprise needs an OAuth app that I create by hand. Is that right, and what redirect URL do I give it?**

Not every one does. Your own OAuth client becomes necessary when the authorization server supports neither of two alternatives: dynamic client registration, or Claude's OAuth client, which relies on a Client ID Metadata Document.

If both are missing, register a client with that authorization server and use this callback URL:

```
https://claude.ai/api/mcp/auth_callback
```

Then record the client ID. One exception affects the choice: the **Tunnel OAuth configuration** connector setting, which stores the endpoint URLs on the connector, is used with dynamic client registration or your own client.